A platform engineer is wiring his company's endpoint console into other internal systems. He needs credentials for the integration, a hook for outside services, an export of data and a way to look back at what users did. He wants to know if Claude can reach those corners of Automox too.

The official Automox MCP server, which connects Claude to an Automox environment, lists tools for audit, data, integration and key management in the Claude marketplace. They include:

```
audit_events_ocsf
audit_trail_user_activity
create_data_extract
create_webhook
create_global_api_key
delete_global_api_key
create_user_api_key
delete_action_set
delete_action_sets_bulk
```

As the names indicate, create_global_api_key and create_user_api_key concern his credentials, create_webhook his hook, create_data_extract his export and audit_trail_user_activity his look back at user actions. These nine are drawn from the server's 133 MCP tools.